**`--trust-workspace false` and plugin keys**

`--trust-workspace false`, given when starting a Claude Code self-hosted runner, makes Claude Code skip the `enabledPlugins` and `extraKnownMarketplaces` keys in repository settings. Without it, a session outside a project thread can take both keys from each repository's `.claude/settings.json`, including in sessions with several repositories. Skipping `enabledPlugins` requires Claude Code v2.1.323 or later. The runner is the process that executes sessions in a self-hosted environment, which is in public beta on Team and Enterprise plans.